**Scripts, workflow, skills, agent definitions and hooks**

A vulnerability located in a script, the workflow, a skill, an agent definition or a hook qualifies for a security report when that component is part of the plugin's own code. Those five kinds of component mark the in-scope boundary drawn by the security policy of Claude Security, the Claude Code plugin in the anthropics/claude-plugins-official repository that scans codebases for vulnerabilities.